A backend engineer who habitually writes single quotes and short lines is preparing his first contribution to a shared set of Claude examples. He also wonders whether an import placed halfway down a notebook will be flagged. Claude Cookbooks (anthropics/claude-cookbooks) settles both questions in the code style part of its CLAUDE.md.

The formatter is Ruff, the line length is 100 characters, and strings use double quotes. Running `make format` formats code with ruff.

Notebooks get more room than ordinary Python files. The rules are relaxed for three kinds of lint finding, each identified by its rule code: mid-file imports (E402), redefinitions (F811), and variable naming (N803 and N806). His import in the middle of a notebook falls under E402, so it is one of the relaxed cases. The listed relaxations are for notebooks specifically.